**Q: My understanding is that /claude-api cost-optimize suggests savings one at a time rather than overhauling everything at once. Is that accurate?**

That's accurate. The `/claude-api cost-optimize` skill from Anthropic profiles where an app's calls go and proposes savings one change at a time. The options it draws on include prompt caching, trimming input and output tokens that aren't needed, effort, and model choice. Anthropic's October 22, 2026 article "Building agents: When to fold subagents into your main agent loop" says the skill can help bring down both cost and latency on a given agent design. It is one of four Claude API skills chained together in Anthropic's subagent migration kit.